Nadia, a platform engineer, cloned her team's Claude Code configuration into a disposable sandbox, then set the variable meant to let deletes of critical paths, like the working directory, run unattended in `bypassPermissions` mode. They still stopped for approval.

Two pieces of inherited configuration can keep that prompt on despite `CLAUDE_CODE_EVEN_MORE_DANGEROUSLY_SKIP_PERMISSIONS`:

- **`permissions.blockReadsOutsideWorkingDirectories` is on.** Nadia has to take the setting out of each settings file where it is `true`, and then restart `claude`. Editing only one of several such files is not enough.
- **A `PreToolUse` hook answers `ask` for a removal.** Here the fix is to change the hook's return value.

The variable requires Claude Code v2.1.311 or later. With it working, a command such as `rm -rf ~` can run without a prompt, so Nadia should limit it to isolated environments whose contents she can afford to lose.